Identification is the first step of the `/matter-intake` skill in the litigation-legal plugin of Anthropic's claude-for-legal repository. It records five items: the matter name as commonly referenced (the skill's example is "Acme v. Us 2026"), the counterparty, the matter type, our role and the jurisdiction. Matter type takes one of `contract | employment | ip | regulatory | investigation | product | other`. Our role takes one of `plaintiff | defendant | claimant | respondent | investigated`. Jurisdiction means the court, arbitration forum or regulatory body.